`copy()` and `with_options()` in the Claude API Python SDK v2 replace the client's credential with the one you pass, whichever kind either is. A base URL and headers that came from the old credential's config or profile leave with it, and the new credential's take over. A base URL you passed yourself stays. `withOptions` in the TypeScript SDK v1 also replaces the credential, so `apiKey: null` is no longer needed beside a token:

```typescript
client.withOptions({ authToken })
```